Someone choosing a luxury hotel may want to see a live public rate next to a live travel advisor rate, along with the total, the cancellation terms and any extras. Breakfast for two and a hotel credit are examples of such extras, grouped under the name Advisor Exclusive Benefits. A Claude marketplace listing claims this comparison for one plugin, FlyBest Hotels — AI Travel Booking.